Three or more user-supplied comparable companies is the point at which the S&P Global tear-sheet skill offers one "Peer Median" column in place of a column per peer. A Peer Median column also appears when the user named no peers but the tools returned peer data anyway. When there are no user comps and no peer data from the tools, the company's multiples stand alone. These rules set the peer columns of the Valuation Snapshot in the Equity Research Tear Sheet.